**Where an agent's search localization appears in Terraform**

Web search results for a Claude Managed Agents agent are localized using an approximate user location. That location is expressed as four strings: a `city`, a `country`, a `region` and a `timezone`. When the agent is retrieved through the `anthropic_beta_agent` data source of the Anthropic Terraform provider (beta pre-release software), all four come back as read-only values inside the attribute called `user_location`, whose full path is shown here:

```
tools.agent_toolset_20260401.configs.web_search.user_location
```